Working with speakers in Zoom Events splits into two groups of APIs. Creating, updating or deleting a speaker falls under the classic OAuth scopes `zoom_events_speakers:write` and `zoom_events_speakers:write:admin`. Listing speakers or fetching a single one falls under `zoom_events_speakers:read` and `zoom_events_speakers:read:admin`. This division comes from `classic-scopes.md`, a reference file in the Zoom plugin of the anthropics/knowledge-work-plugins repository.